An equipment rental firm's runbook has a single entry for leaked secrets on the link between Claude and its booking system. The developer revising it wants separate branches for minor and serious cases.

For an MCP tunnel in Claude Enterprise, which connects Claude to tool servers in a company's network, the branch depends on what was exposed. When only one kind of token, either the connect token or the setup token, could be exposed, the response is the one for a leak. Exposure of both tokens, of a private key (the certificate authority's or the server certificate's), or of an Owner's account calls for responding to a compromise.

The split reflects impersonation risk. Both tokens, a connect token with a private key, or an Owner's account let an attacker run a proxy that Anthropic trusts and read requests.